A travel-planning app has a Stop button that sends an interrupt event to a Claude Managed Agents (beta) session. Its Go backend built that event with `BetaManagedAgentsEventParamsOfUserInterrupt`, and the function is missing after the upgrade to Go SDK v2 for Claude API version `2026-10-21`.

That constructor's sole argument was the type, and v2 made one-value type fields constants that marshal on their own. Four union constructors had nothing else to accept and were removed:

* `BetaManagedAgentsEventParamsOfUserInterrupt`
* `BetaManagedAgentsMultiagentRosterEntryParamsOfBetaManagedAgentsMultiagentSelfs`
* `BetaManagedAgentsCredentialNetworkingParamsOfUnrestricted`
* `BetaOutputBehaviorParamOfCreateNew`

A union here is a struct with a field for each variant. The replacement in all four cases is to set the variant's field to a pointer to the empty struct. For the Stop button, that value is:

```go
anthropic.BetaManagedAgentsEventParamsUnion{
	OfUserInterrupt: &anthropic.BetaManagedAgentsUserInterruptEventParams{},
}
```